**Decision guide: does the Loopio plugin for Claude fit a response team?**

The Loopio plugin links Claude with Loopio, which its Claude Marketplace listing calls "the AI-powered RFP and proposal response platform." RFP stands for request for proposal. Four questions help a team weigh the plugin against its own work.

**Does the team have an active Loopio subscription?** This is the stated requirement. The plugin gives secure access to a team's Loopio content Library, for viewing and managing it, and lets users coordinate and respond to Loopio Projects with Claude.

**Is the work spread across subject matter experts?** The listing's "SME Collaboration" capability addresses this case; SME abbreviates subject matter expert. Users can browse their Loopio projects, review questions and entries, and coordinate workloads across the team.

**Do experts want to finish answers inside Claude?** Under "Respond Easily," the listing says, "Meet your experts where they are." In practice, a user can refine an answer and then save it to a project entry in Loopio directly from Claude.

**Is the team looking for a governed base for its AI-assisted work?** Loopio's listing claims that the plugin makes Loopio a native part of a team's AI tech stack and supplies a governed backbone for sales and response workflows.

A "no" to the first question means the stated requirement is unmet. The other three questions describe the kinds of work that the listing says the plugin supports.